While drawing up an escalation chart for a coworking chain's admin tool, an engineer wonders whether two different refusals need two different owners. One appears when she edits a locked host rule. The other appears when she tries to open a host that a locked rule blocks.

A single branch covers both. In the Claude Tag API, which is in beta and limited to Claude Enterprise organizations, host rules are a Bundle's domain entries. Updating or deleting a read-only entry returns `domain_read_only`. Allowing a host that is blocked by an entry the API can't change returns `credential_host_restricted`. Either way, the entry in question can't be modified through the API, so someone changes it in claude.ai. When claude.ai doesn't list it, the Anthropic account team is the next stop. With `credential_host_restricted`, dropping the host from the request is also an option.